When a product manager wants Claude to add a work item, change an existing one or reprioritize the work, across every workspace they have in the Craft.io product management platform, the relevant details include statuses, priorities, sprints, labels and custom fields. Craft.io's listing in the Claude marketplace groups these create, update and prioritize actions under a capability it calls "Backlog management."